An administrator running the Claude apps gateway for an engineering firm once tried to set a Desktop option centrally and found that the gateway took only a short fixed list of keys. He has been asking employees to change that option themselves.

The gateway's `desktop:` overlay, the part of its configuration that carries Desktop settings, now covers his case. Claude Code 2.1.232 (August 13, 2026) let the overlay accept every released Desktop setting, where it had previously taken 11 hand-listed keys. He can add the setting under `desktop:`.

Spelling and values matter. The overlay is validated at boot against Desktop's own schema, and an unknown or invalid key makes the gateway fail to boot, so he should check each new key before restarting.